**What a Claude Managed Agents coding agent can reach**

Imagine asking an agent to find every use of a deprecated logging function in a GitHub repository, replace it, and propose the change. The agent draws on three kinds of resource in Claude Managed Agents.

*Its sandbox and built-in tools.* In a cloud sandbox, the session's tools and code run inside an isolated Linux container hosted on Anthropic-managed infrastructure. The agent toolset gives the agent these tools to use in its sandbox:

- glob and grep, which could locate the deprecated calls;
- read, write and edit, which could change the files;
- bash, which could run the test suite;
- web search and web fetch, which could look up the replacement function.

*GitHub.* The code is available to those tools because the repository is mounted in the session's sandbox. The pull request takes a different path, through the GitHub MCP server. A plan that mounts the repository has covered the code and still needs the MCP server for pull requests.

*Other agents.* If the repository holds many packages, multiagent orchestration allows the session's agent to delegate, handing work to subagents or arranging it in workflows. In a dynamic workflow the agent writes a program that runs a large number of agents in the background, perhaps one per package, and combines their results. Orchestration also lets the agent consult an advisor model, which could help with a call site that has no obvious replacement.